**Where does the container ID go when continuing a paused turn?**

*Resuming after `pause_turn`. The message history already has everything. Container ID optional?*

Send it. When you continue a paused Agent Skills operation on the Claude Messages API (`pause_turn` signals that the API paused long-running Skill work), the response's container ID must go back in the same `container` object as the Skills. Omit it and the request runs in a new container, losing the files from earlier in the turn. In the Python SDK, the parameter for the continuing request looks like this:

```python
container={
    "id": response.container.id,
    "skills": [
        {
            "type": "custom",
            "skill_id": "skill_01AbCdEfGhIjKlMnOpQrStUv",
            "version": "latest",
        }
    ],
}
```

The paused response also goes back unchanged in `messages`.